Anthropic's article "Extending Claude's capabilities with skills and MCP servers," dated December 19, 2025, gives one getting-started step for combining skills with Model Context Protocol (MCP): "Connect an MCP server, then add a skill that uses it." The MCP server gives Claude access to an external system, service or platform. The skill provides the context Claude needs to use that connection effectively.